A legal operations manager inherits a colleague's setup of the ip-legal plugin from Anthropic's claude-for-legal repository. He needs an overview of everything that can be adjusted before he touches any of it.

Typing `/ip-legal:customize` gives him that overview. After reading the config, the skill has Claude show a customizable map: a grouped list of what is in the practice profile, with a one-line summary of the current value. The map has eleven groups:

1. Company / who you are
2. IP practice profile
3. Risk posture
4. People
5. Portfolio
6. Brand protection
7. Enforcement posture
8. Clearance and FTO (freedom to operate)
9. OSS review (open source software)
10. Workflow
11. Integrations

Claude is then told to ask what he would like to adjust. He can pick one of the groups or describe the change in his own words.